**What `user.interrupt` does and does not stop**

`user.interrupt` is an event for Claude Managed Agents sessions (beta). Sent with no other event alongside it, it lets a `running` session reach `idle`, the status required before the session's agent can be updated; wait for that status before sending the update. Two limits apply. Open workflow runs survive the interrupt, so they keep blocking the update. With async tools, a session can show `running` while its agent is merely waiting, and interrupting then ends the very work being waited on.